With `read:compliance_org_data`, a key can call the Compliance API endpoints for organizations, roles, groups, and effective organization settings. The scope is carried by a Compliance Access Key created in claude.ai. A Console Admin API key cannot hold it, and calling these endpoints with one returns a 403 naming the required scope. Users and group members are outside this scope: they belong to `read:compliance_user_data`.